**Claude declined a request and I resend it to a different model by hand. Does the platform have anything for that second call?**

*Small team, first month on the Claude API. We may move to Microsoft Foundry later.*

Look at fallback credit, a beta feature of Claude Platform. Send the beta header `fallback-credit-2026-07-01` on your request. If a supported model refuses, the response can include a token in `stop_details.fallback_credit_token`. You then retry on a fallback model, again with the beta, and pass the token along to redeem it. Check the field for `null` first, because a refusal has a token only under certain conditions.

A move to Foundry keeps the feature within reach. It is in beta on the Claude API, Claude Platform on AWS, Microsoft Foundry, Amazon Bedrock (bedrock-runtime included) and Claude Models on Google Cloud, in both the Anthropic managed and Google managed versions.